**One site keeps showing up in Claude's search results. How do I get rid of it?**

*Newbie here! Do I need to list every site I do like?*

No. The web search tool in the Messages API has two domain settings. To keep a particular site out, use `blocked_domains`:

```json
{"type": "web_search_20250305", "name": "web_search", "blocked_domains": ["untrustedsource.com"]}
```

Listing the sites you trust is the other approach. With `allowed_domains`, results come only from the domains you name:

```json
{"type": "web_search_20250305", "name": "web_search", "allowed_domains": ["example.com", "trusteddomain.org"]}
```

Pick one of the two for each request. They can't be combined, and a request that includes both `allowed_domains` and `blocked_domains` gets a 400 error.